**Skill Version id (Claude API)**

A Skill Version's id is the unique identifier for that version of a skill in the Claude API. It has two jobs: it addresses the version in paths, and it pins the version in references. An example of the first job is the `{version}` segment of `DELETE /v1/skills/{skill_id}/versions/{version}`, the Delete Skill Version endpoint. Requests to that endpoint that carry the `skills-2025-10-02` beta header use the version's Unix epoch timestamp in the path instead.